Claude Code's OpenTelemetry (OTel) metrics let an organization track or derive code suggestion accept rate, lines of code modified, commits created, pull requests (PRs) created, cost per unit of output and PRs per user. One limit applies: the PR metric counts the PRs Claude Code creates, not what eventually merges. Source control and ticketing systems remain the record of what shipped, so Anthropic advises correlating the telemetry with GitHub or GitLab and the ticket tracker.